With the dispatcher and sandbox pods already down, the operator of a museum's exhibit-research agents has one component left to stop before renaming databases in a restore of self-hosted Claude Managed Agents on Kubernetes: the servers. Two commands do it, where `$server` holds the name of the server's Deployment:

```bash
kubectl -n cma-server scale deployment/$server --replicas=0
kubectl -n cma-server wait --for=delete pod -l anthropic.com/role=server --timeout=90s
```

The first command sets the Deployment in the `cma-server` namespace to zero replicas. The second waits up to 90 seconds for pods labeled `anthropic.com/role=server` to be deleted. If `$server` is not yet set, fill it with `server=$(kubectl -n cma-server get deployment -l anthropic.com/role=server -o jsonpath='{.items[*].metadata.name}')`. Everything must be stopped before the swap, or sessions created since the backup can lose files that were not yet copied.